Engagement and satisfaction can improve when customers of a Claude-powered support agent get an answer bit by bit. Consider a detailed explanation of an insurance policy, which may run long. One option makes the customer wait for the whole explanation to be generated, and the other delivers it progressively so that the response time feels shorter. The progressive option is streaming, and it suits chatbots whose responses may be lengthy.